# Code review: permission rules in a Claude Code settings file

Permission rules tell Claude Code which tool uses to allow, ask about or deny. A rule names a tool, optionally with content in parentheses, in the form `Tool(content)`. This review covers a proposed change to a project's rules.

The proposed allow rules:

```json
{
  "permissions": {
    "allow": [
      "Write(docs/notes.md)",
      "Glob(src/app.ts)",
      "Raed(README.md)"
    ]
  }
}
```

**Comment 1, the `Write` rule.** A path rule on `Write` never matches anything. Claude Code warns `Write(<path>) never matches · use Edit(<path>)`. Change it to `Edit(docs/notes.md)`.

**Comment 2, the `Glob` rule.** The same problem applies here, with the warning `Glob(<path>) never matches · use Read(<path>)`. The working form is `Read(src/app.ts)`.

**Comment 3, the misspelled name.** `Raed` is not a tool. When a name matches no known tool, Claude Code reports `matches no tool · check for typos`. Also check that every rule is well formed, because a malformed one is dropped with `Invalid permission rule "..." was skipped: Malformed Tool(content) rule`.

**Comment 4, the planned follow-up.** The author wants to add an allow rule with parentheses for an MCP (Model Context Protocol) tool. That will not work: for MCP rules, parentheses function only in deny and ask rules that target one tool.

**Comment 5, denying Bash.** The description proposes denying Bash so that Claude uses PowerShell. Denying Bash disables the PowerShell tool as well, and Claude Code says so: `Denying Bash also turns off the PowerShell tool, so Claude has neither`.

The corrected block:

```json
{
  "permissions": {
    "allow": [
      "Edit(docs/notes.md)",
      "Read(src/app.ts)",
      "Read(README.md)"
    ]
  }
}
```